**Artifact creation by content format in Claude analytics**

An organization that wants to know about artifact creation on a particular day, separated by MIME type (the identifier of a content format), can get that breakdown from the Claude API. The data covers one given day and is requested with a `GET` on the analytics path below. In the beta Organization reference this operation is Get Artifact Activity.

```
GET /v1/organizations/analytics/artifacts
```